Two different questions describe someone's authority in Claude for Government. One asks which role the person holds inside their organization, a group of users sharing seats and policies. The other asks whether the person is on the short list that manages the agency's whole deployment, the tenant. People on that list are tenant administrators, and that standing is kept apart from the organization role.